**Default Workspace missing from my List Workspaces results. Bug?**

That is the expected behavior. In the Claude API, `GET /v1/organizations/workspaces` omits the organization's default Workspace unless you request it. The boolean query parameter `include_default` controls this, and its default value is false. Pass true to get the default Workspace in the response:

```bash
curl "https://api.anthropic.com/v1/organizations/workspaces?include_default=true" \
    -H 'anthropic-version: 2026-10-21' \
    -H "Authorization: Bearer $ANTHROPIC_API_KEY"
```

Filtering by ID doesn't override it: `include_default` still applies when you use `ids[]`. Archived Workspaces are governed by a separate parameter, `include_archived`, which is also false by default, so an inventory that should cover both needs both parameters set to true.